How much can a handful of dropped pings really matter? A developer of a tabletop-campaign planner asks this because players vanish for 45 minutes, and his idle-time calls almost always succeed.

Anthropic's prompt caching test on Claude Fable 5.2 gives a measure. Keep-alive requests, sent with `max_tokens: 0` to keep a 5-minute cache warm, timed out just 3 times in 886. All three fell in sessions with 45-minute pauses, under a client that waited 30 seconds without retrying. In each case the cache expired, and the following keep-alive request paid to write the prefix afresh.

Two sessions were affected. Without them, keep-alive averaged $0.65 USD per 5-issue session. With them, it averaged $0.73 USD, which is $0.20 USD more than the 1-hour cache. For breaks of that length on Claude Fable 5.2, the planner is better served by the 1-hour duration.